**From need to extension in Claude Code**

Consider a team that wants its conventions always known, its deployment steps available when called for, its database reachable, and linting run after each edit. In Claude Code those four needs map, in order, to CLAUDE.md, a skill, MCP, and a hook. The mapping generalizes: context that should be constantly present goes in CLAUDE.md, knowledge and workflows needed on demand go in skills, links to outside systems use MCP, and automation uses hooks. Work that should be isolated has its own extension, the subagent.